An engineering manager is uneasy about always-on AI agents making decisions where nobody can see them, and wants a simple way for staff to watch and respond. At ABC Legal, a legal document delivery company using Claude Managed Agents, the agents work under human supervision, according to Anthropic's August 2026 customer story. They post what they did or what they recommend to Slack, where people reply in threads and react with emoji. Hank, ABC Legal's internal code review agent, shows the pattern. It posts every review to a shared Slack channel, and each entry names the pull request and the counts that came out of it, so the trail of what the agent decided is public and searchable.